Frontier Generative AI models, a group that includes Anthropic's Claude, have some limitations at the current stage of the technology. One side effect of those limitations is that Claude now and then gives a response that is incorrect or misleading, even though it is trying to help the user. This byproduct is what Anthropic refers to as "hallucinating" information.